**Q: Our auditor wants to know exactly which purchase each of our sales drew from. I believe Cost Breakdown is the TRES Finance report for that, but can you confirm?**

Confirmed. The TRES Finance report catalog says that the Cost Breakdown Raw Transactions report (`COST_BREAKDOWN_RAW_TRANSACTIONS`) is essential when auditors ask "which specific lot was sold". The catalog lists four uses for it. FIFO/LIFO verification (first in, first out and last in, first out) checks the lot purchase order. Tax-lot tracing shows which acquisitions were consumed. The other two are cross-wallet lot tracking and auditor requests for the full acquisition-to-disposal chain.